After a morning of debugging, Kwame leaves for a long lunch. His Claude Code conversation is huge, and he has taken to writing his own recap and starting fresh so that his next message doesn't carry the whole history.

Idle compaction handles this case. Claude Code compacts a long conversation that you've stepped away from, and the next message sends a summary instead of the full conversation. The `idleCompaction` setting controls it: a Boolean, `true` by default, valid in user, project, local or managed settings, and read by v2.1.290 or later.

It applies only under conditions: a supported session type such as an interactive terminal, `autoCompactEnabled` on, the one-hour prompt cache TTL, a context at the threshold (200,000 tokens by default), and about an hour idle with the computer awake. To opt out:

```json
{
  "idleCompaction": false
}
```